**Q: I clearly remember `"deny": ["WebFetch"]` blocking artifact reads in Claude Code. After updating, it doesn't. Am I misremembering?**

Your memory is right for older versions. Before Claude Code v2.1.268, a bare `WebFetch` deny rule, meaning the tool name without a `domain:` part, blocked every read of an artifact (a page the Artifact tool publishes on claude.ai). A bare `WebFetch` ask rule prompted before each of those reads.

From v2.1.268 on, bare deny and ask rules no longer apply to Artifact tool reads. To deny such reads or prompt before them now, write a `domain:` rule covering `claude.ai` or the `*.claudeusercontent.com` content host, for example `WebFetch(domain:claude.ai)`.